**Q: I'm new to embedding Zoom meetings in a website. Client View and Component View are just two looks for the same API, right? I figured I could switch between them with a setting.**

No, they are separate APIs. The zoom-meeting-sdk-web skill in the partner-built Zoom plugin, which lives in the anthropics/knowledge-work-plugins GitHub repository, flags this as a critical difference: the Zoom Meeting SDK for Web's Client View and Component View are "two completely different APIs with different patterns." They differ in the object you call, the API style (callbacks versus Promises), the UI, the spelling of the password parameter, the event methods, the npm import and the CDN script. Moving from one view to the other means changing the code in each of those places.